**Keeping chatbot conversations independent**

Some products need each conversation to begin with a clean slate. Consider a user-facing chatbot built on the Claude API in which nothing from one chat should influence the next. Such an application gains nothing from persisting information between sessions, and doing so would bring unwanted state into later conversations. The feature to leave out in this case is the memory tool, whose purpose is structured note-taking in external storage that outlives the active context window and the session itself.